**Why a Team or Enterprise member may see no approval picker in Cowork**

A member of a Claude Team or Enterprise organization might look below the Claude Cowork message box and find no picker for choosing when Claude asks permission. That happens when the organization has **Automatically approve** off and no admin has allowed **Skip all approvals**. Likewise, a menu lacking only **Skip all approvals** means an admin hasn't allowed that mode. On these two plans, the set of Cowork approval modes offered to members is the admin's decision.